Shipments and available check-forwarding activity tied to digitized postal mail can be tracked from Claude by users who have a LegalZoom Virtual Mail account. The tool names that match these two topics are `get_shipment_by_mail_item` for shipments and `get_check_deposit_by_mail_item` for checks. Both appear in the tool list of LZ Virtual Mail, the Claude Marketplace listing for LegalZoom's mail-digitizing service.